Fewer tool calls, more consolidated tool calls, reduced preamble, shorter confirmations: a developer who wants all four from an agent on the Claude API can pursue them with a single request parameter, where the model supports it.

```
output_config: {effort: ...}
```

Turning this value down produces those results. It shifts the tradeoff away from thoroughness and toward token efficiency, and the parameter is named effort.